**`usage.iterations`: where to see who wrote a thread's response**

`usage.iterations` reveals whether server-side fallback stepped in on a Claude API message thread (beta). A `fallback_message` entry there means a fallback model produced the response. With no such entry, you continue the thread from the response `id` normally. When streaming, take the entry from the final `message_delta` event. This is the second check, though. Look at `stop_reason` first, since `"refusal"` and `"schema_enforcement_failed"` each have their own recovery and are handled before you inspect `usage.iterations`.